Adding repeated eval runs will not help when the noise comes from a generation step and all those runs read one build. Suppose a Claude-powered app's prompt produces a retrieval index, and rebuilding it without edits shifts the score by more than one edit could plausibly achieve. A hillclimb on that app has two ways forward. It can shorten the path between what is tuned and what is scored, or it can generate each variant K times and compare the averages across those builds, known as build-pooled means.